The ZDR terms apply to platforms that pass zero data retention (ZDR) on to their end customers. On certain Claude models, the terms must be in place before the platform offers ZDR in promptable offerings. The Anthropic account team can confirm whether the platform's models are affected and give the date by which user profiles, the per-customer records for Claude API traffic, must be set up. Offering any model with standard data retention doesn't depend on these terms.